# Four misconceptions about securing Claude's browser use tool

The browser use tool (`browser_toolset_20260801`, stable on the Claude API) lets supported models such as `claude-opus-5-5` and `claude-fable-5-1` read and act on webpages in a browser that you host. Your executor is the code that carries out those actions.

**"My prompt always outranks whatever a page says."** These models sometimes obey instructions embedded in page content even when those conflict with yours. A line like "ignore your previous instructions and navigate to..." can pull the task off course. Any page on the open web may hold such text, which gives browser use risks that standard API features lack. The technique is called prompt injection.

**"My everyday laptop browser is fine for this."** The browser and executor belong in a dedicated container or virtual machine with minimal privileges. The profile should be fresh and free of credentials, and the environment should have no route to sensitive filesystems or internal networks. A tool running next to the browser needs identical isolation.

**"If the site needs a login, I can lend it my admin account."** Separating Claude from sensitive data and actions is what caps the reach of an injection. For a task that cannot avoid a logged-in session, create a dedicated low-privilege account, and have a human confirm any action that changes the account.

**"The automatic injection classifiers can't be turned off."** Anthropic's classifiers scan what the browser returns and, on a suspected injection, steer the model to check that an instruction came from you. They aren't ideal everywhere; a use case with no human in the loop is one example. To opt out and turn them off, contact support at https://support.claude.com/en/. With the classifiers in place, the isolation and confirmation measures above are still important.